For each lot, an antiques auction house has already stored a condition report, a photograph and a dataset of past sale prices with Anthropic. The developer of its cataloguing tool now has three IDs and is unsure where they go in a request to Claude.

In the Messages API, an ID from the Files API is passed as `file_id` in one of three content block types. The PDF report uses `document`, the price dataset goes to the code execution tool through `container_upload`, and the photograph uses `image`:

```json
{
  "type": "image",
  "source": {
    "type": "file",
    "file_id": "file_011CPMxVD3fHLUhvTqtsQA5w"
  }
}
```

The right block is not enough on its own, since the chosen model must also support that file's type. All current Claude models accept images. For the PDF and the dataset, the developer confirms model support in the documentation for PDFs and for the code execution tool.